**How the `setup` service takes its arguments**

Deployments of MCP tunnels on Claude Platform (research preview) that use Docker Compose with programmatic access define a service named `setup`. It runs the setup component, which authenticates through Workload Identity Federation. The service definition has an `entrypoint` and a `command`, and the `command` holds the `init` arguments. This split explains how two maintenance tasks are invoked, both from inside the `mcp-tunnel/` directory.

Anything typed after `docker compose run --rm setup` takes the place of `command`, and the `entrypoint` stays. Certificate renewal relies on this behavior:

```bash
docker compose run --rm setup renew-cert --output=dir:/data
```

The container executes `/setup renew-cert --output=dir:/data`, without the `init` arguments. Running it in time is up to the operator, who has to monitor the server certificate's expiry and renew before that date. Adding `--renew-before=720h` turns the command into a no-op whenever more than 30 days of validity remain, so it can safely run on a fixed schedule.

Token rotation works through the stored `command` instead. The operator opens `docker-compose.yaml` and raises the integer in the service's `--token-version` argument, for instance from `--token-version=1` to `--token-version=2`, before re-running the setup component with no extra arguments. An unchanged number makes the setup binary refuse the rotation. The edit belongs in the file and not on the command line, because a value written in `docker-compose.yaml` is still there for future runs of the setup component.